**Claude Tag channel and workspace events**

Four Activity Feed events describe a Slack channel or Slack workspace in Claude Tag, which event names call an agent:

| Event | Recorded when |
| --- | --- |
| `ccr_agent_created` | It is set up |
| `ccr_agent_slack_binding_created` | It is set up and tied to its Slack IDs |
| `ccr_agent_updated` | One of its settings changes |
| `ccr_agent_deleted` | It is removed |

They are recorded while the Compliance API is on, for changes in claude.ai or through the Claude Tag API (beta, Claude Enterprise only).